Students under 13 became reachable for one K-12 AI assistant after Anthropic supplied clear guidelines for working with that age group, a change its architect said "opened up a whole new generation of learners." Adam Webster, who made the remark, also said Anthropic had immediately put its trust and safety team to work evaluating and approving the use case. The assistant in question is RileyBot, which runs on Claude.